A help-desk startup routes tickets across several Claude models, such as Claude Haiku 5.5 for triage and Claude Opus 5.6 for hard escalations. All of them receive the same long product manual. One engineer has begun writing a per-model allowlist to decide where the repeated manual can be processed more cheaply.

For active models, that list is unnecessary. Prompt caching, which lets the API resume from a stored prompt prefix to reduce cost and processing time, is supported on all active Claude models. This covers both ways of enabling it in the Messages API: automatic caching, which uses one top-level `cache_control` field, and explicit breakpoints, which put `cache_control` on individual content blocks.

The check worth keeping concerns the platform. On Amazon Bedrock (`bedrock-runtime`), a top-level `cache_control` field returns a 400 error, so requests there need explicit breakpoints.